Claude Code's self-hosted Agent Proxy connects to private address ranges, so administrators should block new connections to ranges that sessions don't need. Examples are a cluster's control plane, admin and production networks, and the runners' own network. If the metadata address of your cloud or platform isn't link-local, block it as well, unless the proxy's cloud identity needs it. While adding these blocks, keep the proxy's outbound paths and its cloud credentials endpoint reachable.